At a ski resort, the lift-operations assistant is getting a pre-season tune-up. One ticket asks for the rarely used avalanche-report tool to load on demand and also mark the end of the cached prompt. Another asks for the snow-depth tool to have enforced arguments while being called from sandboxed scripts.

Each ticket hits one of the two combinations that the Claude API rules out. Optional tool properties can otherwise be mixed on one tool.

First, `defer_loading: true` (load only when tool search finds the tool) can't share a tool with `cache_control` (a prompt-cache breakpoint). Defer the avalanche tool and put the breakpoint on a non-deferred one.

Second, a user-defined tool with `strict: true` can't list a code execution caller such as `"code_execution_20260120"` in `allowed_callers`. The snow-depth tool has to give up either `strict` or that caller.